The Control Plane plugin for Claude includes tools for inspecting, diagnosing, and exporting. Its marketplace page lists `diagnose_workload`, `export_terraform`, and `browse_templates`, along with eight tools whose names begin with `get_`: `get_installed_template`, `get_pricing`, `get_resource`, `get_app_files`, `get_repository_files`, `get_image_build`, `get_command`, and `get_cpln_skill`.